**Q: What does Claude Duet do with LinkedIn, Docusign, HubSpot and Canva, specifically?**

Anthropic lists one use for each, all through Claude Marketplace connectors and plugins. With LinkedIn, Claude Duet, the app where Claude works as a proactive agent, drafts a job posting and publishes it after you have edited and approved it. With Docusign, it helps prepare agreements and sends them out for review and signature. In HubSpot, it uses the contact and deal history to draft follow-up emails. In Canva, it can take your product launch and turn it into a social campaign.